**Timeline: from written sections to a Word file in Task 5**

Task 5 (Report Assembly) of the initiating-coverage skill, found in the equity-research plugin of Anthropic's financial-services repository, sets an order for its later steps.

**Step 4, third synthesis section.** After the investment thesis and the risk assessment, Claude writes Price Target & Recommendation in 300-500 words. It contains the final recommendation, the price target with upside %, the key catalysts with their timeframes, and the key risks to that target.

**Step 4, final synthesis section.** The Investment Summary waits until the full analysis is complete. Its 500-700 words become Page 1, in 3-4 detailed bullets with bold headers that synthesize all findings.

**Step 5.** The company research from Task 1, 6-8K words long, is brought in almost verbatim. The skill considers it professional, substantive analysis already and tells Claude not to rewrite it. The text is reformatted from markdown for Word, gains Task 4 charts inline, and receives only minor style adjustments for consistency.

**Step 6, Phase A.** A real DOCX file is created, since markdown is not accepted as the output. Fonts, headers and footers are styled, Page 1 is created for the Investment Summary (still written last), and a placeholder is added for the Table of Contents.

**Step 6, Phase B.** Claude uses the Read tool on `[Company]_Research_Document_[Date].md` and identifies sections by headers of the form `## Section Title`. Its DOCX skill converts them to Word and inserts the actual image files, so nothing is copied and pasted by hand. This phase supplies 40-50% of the report.